**Q: Can you show me what a good Claude Enterprise rollout objective looks like? Mine keeps coming out vague.**

The Claude Academy course "Deploying Claude Enterprise with Confidence" uses a fictional company, Pluto, with five business units: Retail, B2B, Payments & Trust, Platform, and Ops. Payments & Trust operates under financial regulation.

Pluto's objective is for all five units to use Claude in daily work by the end of the quarter, measured as weekly active usage in each unit, without a single security escalation from Payments & Trust. The first half is the company-wide ambition, specific and tangible. The second half is the constraint that must hold. When a choice would speed adoption but risks that escalation, Pluto takes the slower path.